A failed command showing exit status 0 was possible under zsh because that shell treats a bare `exit` at the end of a trap as returning the status of the trap's last command. The wrapper's cleanup trap ended exactly that way. This affected network-restricting wraps on Linux with `binShell` set to zsh in Anthropic Sandbox Runtime (srt) through v0.0.77; bash (the default) and dash never showed it. The first release after v0.0.77 and later ones pass on the wrapped command's real status.